**Why `claude rm` keeps a background session and its worktree**

When a Claude Code background session runs in a hook-created worktree that still holds files, `claude rm` leaves the session and the worktree in place. To get the cleanup hook to run for that worktree, confirm the delete in agent view. Even then, Claude Code first checks the stored path and rejects it if it is a symlink or goes through one below the repository root. This verification happens before Claude Code runs your `WorktreeRemove` hook.